The Claude Cookbook includes a recipe, "Dreaming with a dynamic workflow", for building your own dream. It serves developers who want more control than they get from Dreams, the Claude Managed Agents feature (research preview on the Claude API) that curates agent memory from past sessions. With a self-built dream, you choose the prompts and models, and you decide when it runs, which transcripts it reads and what it does with them.